**Fetching active alerts for a US state in the Python MCP weather server**

An input of `ca` leads to a request for `https://api.weather.gov/alerts/active/area/CA`, because the two-letter state code is uppercased before it goes into the National Weather Service URL. The alerts that come back are formatted one by one, and a `---` line separates them in the text content. In the Python Model Context Protocol (MCP) weather tutorial, which needs SDK 2.4.0 or higher, the tool that behaves this way is `get_alerts`. It builds the text from its `Alerts` object with the `format_alert` helper:

```python
text = "\n---\n".join(format_alert(alert) for alert in alerts.alerts)
```